# Migration Guide: Moving Python Error Handling from `messages.create` to `messages.stream`

Suppose a script calls the Claude API with `client.messages.create(...)` in the latest Anthropic Python SDK and has four branches: `EnforcedSpendLimitReachedError` for one error code, `RateLimitError` for other 429s, `APIConnectionError` for a network failure or timeout with no response, and `APIStatusError` for every other error response. Each fires only after any SDK retries have failed. Switching to streaming changes part of this design.

**Step 1: Keep the existing branches.** A streaming request that fails before its stream starts raises the same errors as a non-streaming call.

**Step 2: Extend the last branch.** An error sent inside an open stream (an *error event*) always arrives as `APIStatusError`, with status 200 or none. The code-class and status branches never see it, so inspect `e.type`, for example for `"overloaded_error"`.

**Step 3: Match codes by value.** An error event may carry an error code. Compare `e.error_code` with the string `"enforced_spend_limit_reached"`. Ruby compares with `:enforced_spend_limit_reached`, Go with `anthropic.ErrorCodeEnforcedSpendLimitReached` and Rust with `ErrorCode::EnforcedSpendLimitReached`.

**Step 4: Put the whole stream inside `try`,** including the loop over `text_stream`, and re-raise whatever is not handled.

```python
import anthropic

client = anthropic.Anthropic()

try:
    with client.messages.stream(
        model="claude-opus-5-6",
        max_tokens=1024,
        messages=[{"role": "user", "content": "Draft a packing list."}],
    ) as stream:
        for text in stream.text_stream:
            print(text, end="", flush=True)
except anthropic.EnforcedSpendLimitReachedError as e:
    print("Spend cap, before the stream:", e.api_message)
except anthropic.RateLimitError as e:
    print("Other 429:", e.request_id)
except anthropic.APIConnectionError:
    print("No response")
except anthropic.APIStatusError as e:
    if e.error_code == "enforced_spend_limit_reached":
        print("\nSpend cap code:", e.api_message)
    elif e.type == "overloaded_error":
        print("\nOverloaded:", e.api_message)
    else:
        raise
```